**Can a mod's approval make Claude Code stop prompting me when Claude asks me a question mid-task?**

No, as of Claude Code v2.1.292. A mod can approve tool calls by handling the `tool.check` event, but that approval leaves the prompt in place for any tool that requires user interaction. `AskUserQuestion` is one such tool, and so is any MCP tool marked `requiresUserInteraction`. For those, you still see the prompt after the mod says yes.

The behavior requires v2.1.292 or later, so check your version before depending on it. Hooks face a similar limit for the MCP case: an MCP tool marked `requiresUserInteraction` keeps prompting when a hook returns `"allow"`.